**Q: Zoom Meeting SDK, React Native wrapper. `jwtToken` in `initSDK` is the Meeting SDK JWT, right?**

Right. The Zoom plugin for Claude, found under `partner-built/zoom-plugin` in Anthropic's knowledge-work-plugins GitHub repository, describes the `jwtToken` passed to `initSDK` as a Meeting SDK JWT, and its purpose is SDK authorization. It is one of the two token types that the wrapper uses. The other is `zoomAccessToken`, which goes to `startMeeting` and holds a ZAK token for starting a meeting as host. In the plugin's flow guidance, both the participant join and the host start begin with the same call:

```
initSDK(jwtToken)
```